The coverage of Access Transparency, which reports Anthropic personnel's views of customer content through the Compliance API, does not extend to Claude's apps or consumer plans. Under Claude for Enterprise and Claude Apps, the uncovered products are claude.ai Enterprise seats, Claude for Work, Cowork and Claude in Chrome. Among consumer products, the Claude Free, Pro, Max and Ultra plans are uncovered too. Content in any of these yields no `anthropic_access` activity.